An IT help desk agent on `claude-opus-5-6` closes tickets too early. It starts a laptop diagnostic that takes minutes, the application answers the call with a `tool_result` marked `status: "running"`, and Claude writes that the diagnostic is underway and calls no tool. The application reads the ended turn as a finished job and marks the ticket resolved.

With async tools on the Claude Messages API, that response is normal. When Claude has something to tell the user, it may say it and end its turn while the call is still running. The work has not ended: the call is running until its final result is in `messages`.

The application should keep the ticket open and, once the diagnostic completes, send a new `user` message:

```json
{ "role": "user", "content": [
  { "type": "tool_result", "tool_use_id": "toolu_01", "content": "Disk check failed." }
] }
```